# How to Start a Project with Anthropic's Commerce Agent Blueprint

Anthropic's commerce agent blueprint is a repository of complete, working agents built on Claude. These steps show how an engineering team can move from evaluation to a customized deployment.

1. **Pick the agent and the vertical.** The blueprint supplies reference implementations of a shopping agent, which serves customers, and a merchant agent, which serves the people running the store. It covers retail, travel, telecom and ticketing platforms.

2. **Watch it run first.** A self-guided demo shows the agents working before the team writes any code.

3. **Choose a way to build.** Either agent can be built with the Messages API, the Agent SDK or Claude Managed Agents. Claude Managed Agents was in beta when the blueprint launched.

4. **Customize with Claude Code.** Teams work with Claude Code to adapt the implementations to their own catalogs, policies, brand and more. The blueprint ships with a Claude Code plugin for getting started.

5. **Connect the shopping agent to your systems.** This agent lives inside your app or website. The blueprint provides integration points for five things: catalog, cart, checkout, customer preferences and order history.

6. **Supply payment yourself.** The blueprint leaves payment to the company. That can mean the checkout you already run or an agentic payments provider.

7. **Deploy where you already build with Claude.** The code runs on platforms including the Claude API, Amazon Bedrock, Microsoft Foundry and Google Cloud Vertex AI.